Specific factual claims, as the marketing-claims-review skill in Anthropic's claude-for-legal product-legal plugin defines them, are measurable, specific statements that a reasonable person might rely on. The skill pairs examples with the substantiation to look for. "50% faster than [competitor]" calls for benchmark data, a disclosed methodology and a date. "Saves 5 hours per week" calls for a study or customer data with a disclosed sample. "Trusted by 10,000 companies" calls for an actual count of companies that currently trust the product, not cumulative signups.